**Q: Half my day is spent in an old vendor portal and an internal dashboard, and neither connects to Claude. I'm guessing Claude in Chrome could still work in them through my normal login. Right?**

Yes. Many everyday tools connect to Claude, but many others don't, and Anthropic names internal dashboards, legacy systems and vendor portals as examples. Claude in Chrome lets Claude access those tools through the browser. It can view the page you're on and act on it by reading and typing text, clicking links, navigating between pages and filling out forms. It does this using your existing logins.